**Decision guide: where to go in the new Claude Organization settings menu**

This guide applies to Claude Team and Enterprise plans with the new Organization settings menu, which groups pages into named sections and places several controls at the top of the page. Match your need to one of the cases below.

**You need the Billing page or the Usage page.** Open the Spend section. Both pages are grouped there.

**You need a page that covers your whole organization.** Open the Organization section. It holds Organization and access, Data and privacy, Capabilities, API, and Git providers, along with other organization-wide pages. Someone looking for the API page or the Git providers page should therefore start under Organization.

**You know the name of a setting but not which section holds it.** Use Search, located at the top of the page, and look the setting up by name. The keyboard shortcut is Cmd+K, or Ctrl+K on Windows, and it works on most pages.

**You want to bring new members into the organization.** Select the plus button, which is also at the top of the page.

A short test separates these cases. When the destination is a page whose section you already know, such as Usage under Spend or Capabilities under Organization, go through the menu. When you have only a name, Search spares you from guessing the section. When the goal is an invitation, the plus button is the control to use.